Tomás runs automated reviews of research briefs, and the reviewer's comments arrive as long paragraphs in which the actual problems are hard to find.

In Outcomes for Claude Managed Agents (beta `managed-agents-2026-04-01`), the grader agent's explanation is the writer agent's only signal, so the rubric should dictate its format. The Claude Cookbook rubric, which covers seven topics, requires three things in order:

- A first line reading `Coverage N/7. Citations M/K verified.`
- One bullet of at most one sentence per failed coverage item, naming the item and the bar it missed, such as `Item 3 Utilization breakeven - MISSING. <what's missing>`
- One bullet of at most one sentence per failed citation, in the form `[n] domain - REASON. <what's wrong and what to do>`

Tomás adds a similar output-format block to the end of his `rubric` in the `user.define_outcome` event, changing the 7 to his own topic count.